**Briefing: Trusted Devices for Remote Control in Claude Code**

*What was announced.* Anthropic's changelog entry of June 25, 2026 introduced Trusted Devices, a beta feature for Claude Code. It gives admins of organizations on the Team and Enterprise plans the option of requiring a verified device for Remote Control, the feature through which a member views or steers a local Claude Code session remotely.

*What changes for members.* When Trusted Devices is on, verification comes before remote access. A member of the organization must verify their device first, and only then can they view or steer their local Claude Code sessions remotely. The requirement covers both activities, so watching a session remotely calls for a verified device just as directing one does.

*Who turns it on, and where.* The requirement is an organization setting, and an Owner enables it. The control is named "Require trusted devices" and sits in Organization settings > Capabilities > Remote sessions.

*Summary of the announcement.*

| Item | Detail |
|---|---|
| Feature | Trusted Devices |
| Applies to | Remote Control in Claude Code |
| Announced | June 25, 2026 |
| Status at announcement | Beta |
| Plans | Team and Enterprise |
| Enabled by | An Owner |
| Setting name | Require trusted devices |
| Location | Organization settings > Capabilities > Remote sessions |